**Can I set `max_iterations` to 50 on a Claude Managed Agents outcome? The task is hard and I want plenty of revision.**

No, 20 is the maximum. `max_iterations` is an optional integer on the `user.define_outcome` event in Managed Agents (beta). It caps the loop in which the agent iterates, a grader scores the work against your rubric, and the agent revises. When you leave it out, the default is 3. For the most room, ask for the ceiling:

```python
{
    "type": "user.define_outcome",
    "description": "Write a migration plan as a Markdown report",
    "rubric": {"type": "text", "content": RUBRIC_MD},
    "max_iterations": 20,
}
```

The number is a limit rather than a target. The loop stops sooner if the artifact meets the rubric or the outcome is interrupted.